`workspace_member_spend_limit_deleted` is the Compliance API activity type that records the deletion of a Claude Code spend limit, whether that limit was per-member or the workspace default. It is returned by `GET /v1/compliance/activities` as a `WorkspaceMemberSpendLimitDeleted` object. Besides `actor`, it can include `account_id`, `spend_limit_id` and `workspace_id`, each an optional string that may be null.